Viewing an organization's report on Claude Academy, Anthropic's site of courses on using Claude, takes no code: Org reports inside Claude Academy shows it. Other goals call for the data in your own systems. A learning management system may need to display the courses members completed, completions may need to be lined up with your teams or departments, or members who earn a badge may deserve recognition. For those cases a Claude Enterprise organization uses the Admin API's Claude Academy enrollments endpoint.